**Q: Token count is what I pay for, so prompt length must be the main cost driver in my Claude API agent, right?**

Not once the prompt is cached. In eval-driven cost searches, prompt cost tracked the extra actions a prompt triggered rather than its length. One measured decomposition found that a single extra tool round added roughly a third of the per-case cost, while longer text that caused no additional behavior was nearly free. That second result holds only when the text is cached, so confirm that `cache_read_input_tokens` is nonzero in your responses before relying on it. A short sentence that makes the agent call another tool can therefore cost more than several inert cached paragraphs. Re-measure these figures on your own eval.